**Q: Where do I download the server for Claude apps gateway?**

There is no separate server to download. Claude apps gateway, the self-hosted service that sits between Claude Code clients and your model provider, ships inside the `claude` binary. The executable a developer uses for Claude Code on a laptop can also act as the gateway server when you start it with the `gateway` subcommand and a YAML configuration file:

```bash
claude gateway --config gateway.yaml
```

The machine running the gateway needs Claude Code v2.1.195 or later, as does each developer's machine; `claude update` fetches the latest release.